How much material can be attached to one Claude Managed Agents (beta) session depends on the kind of material. An agent that works on a client library and its server together can have both codebases, because multiple GitHub repositories per session are supported through `github_repository` resources. Uploaded documents and datasets have a hard ceiling of 999 per session, which is the limit on file resources.